Two mistakes are ruled out when a data source fails during a growth report. One is showing the connector's error in the middle of the brief. The other is letting part of the report disappear for lack of data without telling the owner. The gap has to be mentioned, and the place for it is the bottom of the page. Claude gets both prohibitions from the output template of growth-pulse, a skill in Anthropic's Small Business plugin.